**The Tier dropdown on a Claude Team plan**

The Tier dropdown in Organization settings > Members sets a member's seat type on a Claude Team plan, and it shows only the seat types that the plan already owns. With zero Premium seats, "Premium" is not among the options. An Owner or Primary Owner has to purchase at least one Premium seat first, and after that "Premium" can be selected from the dropdown.